"We no longer make the agent check with us every time, so the approval code is dead," a teammate argued while trimming a Go service that enriches a hardware distributor's parts catalog through Claude Managed Agents.

Deleting that branch would be a mistake. `EvaluatedPermission` is a field on each stream event, and its `ask` value means that a tool call is paused until the client decides. Two cases produce it. One is `always_ask`. The other is `auto` when no determination was reached for the call. Moving away from `always_ask` to `auto` therefore still leaves calls that can wait on the service.

In the Go SDK, one comparison covers both cases:

```go
current := stream.Current()
if current.EvaluatedPermission == anthropic.BetaManagedAgentsAgentEvaluatedPermissionAsk {
    // always_ask, or auto with no determination
}
```

Inside that branch, the service sends an `OfUserToolConfirmation` event through `client.Beta.Sessions.Events.Send`, denying the call if no person is attending.